Marcus wrote a Claude Code mod to block messages containing his unfinished-draft marker. The messages reach Claude anyway, and an error mentions `a drop after its next() was answered`. His JavaScript hook, the handler for the `prompt.submit` event, looks like this:

```javascript
on('prompt.submit', async ($, e, next) => {
  const result = await next(e)
  if (e.text.includes('DRAFT')) return { drop: 'Unfinished draft' }
  return result
})
```

The order is the bug. `next(e)` calls the next handler in the chain, ending with Claude Code's own behavior, so the prompt has been let through by the time he returns `drop`. A late drop doesn't stop the prompt, and the hook fails with that message. The decision has to come before any call to `next`:

```javascript
on('prompt.submit', async ($, e, next) => {
  if (e.text.includes('DRAFT')) return { drop: 'Unfinished draft' }
  return next(e)
})
```